**Locating the active signer for a non-ECDSA algorithm**

The key signing new checkpoints under an algorithm such as `ml_dsa_65` is not found at the very top of the key list, because ECDSA keys come first. Scan down to the first entry with the `algorithm` you want; that one is the active signer, and later entries of the same type are sorted newest first. This ordering applies to the never-empty `log_keys` array that the Compliance API returns from `GET /v1/compliance/transparency_log/keys` for the beta Access Transparency transparency log.